`memory-seed/postmortem-conventions.md`, the postmortem conventions file of the "Ship Your First Managed Agent" workshop sample in anthropics/cwc-workshops, ends with a rule about earlier incidents: "If a follow-up from an earlier postmortem would have prevented this one, say so and link the earlier incident." A postmortem is the report written after an incident. When the condition holds, the new report has two duties, which are to state the fact and to include a link to the older incident.